Customer-managed encryption keys (CMEK), which Claude Platform on AWS supports with AWS KMS keys only, can affect one step of enabling HIPAA readiness. Anthropic normally emails a record when an organization accepts its Business Associate Agreement (BAA). With such a key on any workspace in the organization, that email might not be sent. The alternative is to download the BAA from the **HIPAA compliance** card in the Claude Console once it has been accepted.